Some customers of a furniture-assembly help line see an error page before their chat even opens. The Python backend asks Claude Managed Agents for a session whose agent can reply during slow manual lookups, and for certain agents the create returns a 400 with `error.details.error_code` equal to `"async_tools_unsupported"`.

The request included `async_tools={"type": "enabled"}`. That error code means one of three things: a model doesn't support async tools, they aren't offered to the caller, or they aren't offered for the session's configuration. The fix is to create the session again without the field:

```python
session = client.beta.sessions.create(
    agent=AGENT_ID,
    environment_id=ENVIRONMENT_ID,
)
```

The new session has `{"type": "disabled"}`, so its agent does nothing else until its tool calls have results. Since the behavior differs from what was requested, tell the user that async tools are off.